Even without customization, answers from Claude 3 Opus were excellent and Perplexity's users were happy with them, one engineer at the company said. Perplexity nonetheless customized Claude so that its outputs matched the company's ideal vision of how an answer should be presented. Both points were made in Anthropic's customer story about Perplexity by infrastructure engineer Aarash Heydari.